**Q: Which `.gitignore` entries do I need for an eval built with `/claude-api build-eval`, and what stays tracked?**

With the recommended "Commit the eval" option, add these four lines so that derived and bulk output stays out of the repo:

```gitignore
**/traces/
report.html
state.json
trajectory/
```

Four things get committed: the runner (the script that calls your Claude app on each case), the inputs, the grader, and `.claude/hillclimb/<flow>/` minus `traces/`, the directory that holds the run transcripts. Leaving out `report.html` is safe because it is derived output that the skill's report builder can regenerate from the flow directory. If you choose this option during the workflow, it writes the `.gitignore` lines, stages the files and commits for you.